**Three clinics, three different reconnects**

A dental appointment reminder service needs fresh approvals from three clinics, and its developer wonders whether one script fits them all. It doesn't. In Linked billing, part of the Claude Platform OAuth beta, a connection ties a customer's Claude organization to a user profile in your organization, and its state decides whether you unlink first.

- The first clinic shows **Unlinked**. Its connection has ended, so nothing is left to unlink, and the clinic approves again with its existing profile.
- The second is active with no refresh token. Leave it linked and send it to approve with the same `scope`, unless an access token leaked, in which case unlink first.
- The third is active and approved `offline_access`, so a refresh token exists. Unlink it, then request approval, even if your copy of that token is gone.